**I'm writing the bootstrap script for a fresh project on Claude Managed Agents, and nothing exists in it yet. What order do the first calls go in?**

Create the agent first and the session second. CreateAgent (`POST /v1/agents`) saves an agent configuration, and CreateSession (`POST /v1/sessions`) needs such an agent to exist already, so every flow opens with the agent.

In the Python and TypeScript SDKs the order is `client.beta.agents.create`, then `client.beta.sessions.create`; Go uses `client.Beta.Agents.New`, then `client.Beta.Sessions.New`. The session points at the saved agent through its `agent` field. A bare ID string such as `agent="agent_abc123"` selects the latest version, while `{type: "agent", id, version}` pins one. Both endpoints are in beta and require `anthropic-beta: managed-agents-2026-04-01`, which the SDKs send automatically.